So that users know how complete a vendor agreement report is, Claude is instructed always to list the systems it searched and those it did not. A missing MCP (Model Context Protocol) connection to the contract lifecycle management (CLM) system calls for suggesting a manual check there. A missing email connection calls for suggesting the searches "[vendor name] agreement" or "[vendor name] NDA", an NDA being a non-disclosure agreement. Finding no agreements calls for a clear statement and a question about other storage. These instructions come from the vendor-check skill in Anthropic's Legal Productivity Plugin.